An SEO-audit agent on the Claude API crawls a site, then adjusts its request settings for the final report. The messages are untouched, yet the report step writes the conversation to the prompt cache again.

Request parameters can break the cache mid-task just as text edits do. The ones to audit are:

- changing `thinking` or top-level `effort` between requests, either of which should be treated as starting the cache over
- setting or changing a structured-output format
- switching `speed`
- changing a task budget partway through

If the agent adds an output format only when it reaches the report, that addition is a breaker. Holding these settings steady across the task avoids the loss.

One change is safe. Sending `effort` explicitly at the model's default value is the same as omitting it, so it leaves the cache intact.